Months after a Model Context Protocol (MCP) feature's deprecation proposal reached Final, a contributor learns that attackers are exploiting the feature, the exploitation is documented, and it cannot be mitigated in place. She wants the removal brought forward, and she is unsure where that decision gets written down.

Expedited removal under the MCP Feature Lifecycle and Deprecation policy covers this case. Shortening the deprecation window needs Core Maintainer approval under the MCP governance decision process. Where that approval is recorded depends on timing. Normally it goes in the deprecation SEP (Specification Enhancement Proposal) itself. When the risk surfaces after that SEP is already Final, as here, it goes in a short expedited-removal SEP that references the original. The shortened window must still leave ninety days or more between the feature becoming Deprecated and its earliest removal.